**`localhost`, `127.0.0.1` and `[::1]` in Linked billing redirect URIs**

`localhost`, `127.0.0.1` and `[::1]` are the three hosts that make a redirect URI local on a Linked billing app (Claude Platform OAuth, beta). A local redirect URI is exempt from the rule that redirect URIs sit on the homepage's domain, and the Claude Console leaves it out when checking for proven domains. Changing one on a live app sends the app to Anthropic's review all the same, unless the organization has invoiced billing, where no change starts a review.